To see what CI will check before pushing a change to the Anthropic SDK for Rust, a contributor runs the same two commands that CI uses:

```
./scripts/lint
./scripts/test
```

No real endpoint is contacted in a default run, because a test that needs one stays skipped until an environment variable enables it. Someone who only wants a fast check of one thing may invoke the underlying tools directly. These instructions are in the `CLAUDE.md` of the anthropic-sdk-rust repository.